**If my MCP server supports Enterprise-Managed Authorization, every client will just pick it up automatically, won't it?**

It won't. Support for Model Context Protocol (MCP) authorization extensions varies by client. Both official extensions, OAuth Client Credentials and Enterprise-Managed Authorization, require explicit support from the MCP client, and neither is ever active by default.

Server-side support alone is therefore not enough. Before you plan a rollout around either extension, check that each MCP client you intend to use supports it; the MCP client matrix gives a full breakdown by client. The same check applies to machine-to-machine setups: a background service can use OAuth Client Credentials only if its MCP client explicitly supports that extension.